`Metadata-Flavor: Google` is the header a Google Cloud workload sends when asking the metadata server for the identity token used in Claude API Workload Identity Federation (WIF). The full request is:

```text
GET http://metadata.google.internal/computeMetadata/v1/instance/service-accounts/default/identity?audience=https://api.anthropic.com&format=full
Metadata-Flavor: Google
```

Set `audience` to the value you register on the Anthropic side. Keep `format=full` in the query string so the returned token carries the `email` claim, which holds the readable service account address that the Anthropic federation rule matches along with `sub`.